`user.custom_tool_result` is the event that answers a custom tool call in Claude Managed Agents (beta). Its `custom_tool_use_id` field holds the `id` of the `agent.custom_tool_use` event being answered, and `content` carries the output as text blocks. In Python, you run your function with the event's `input` and then send the result to the session:

```python
result = get_weather(**event.input)
client.beta.sessions.events.send(
    session.id,
    events=[
        {
            "type": "user.custom_tool_result",
            "custom_tool_use_id": event.id,
            "content": [{"type": "text", "text": result}],
        }
    ],
)
```